A neuroscientist sees that quality filtering removed many cells he believes are healthy neurons. His sequencing run was technically clean, and he wants to know whether loosening the filter is defensible.

The scverse QC guidelines in the single-cell-rna-qc skill of Anthropic's bio-research plugin describe when to consider it. The skill sets outlier bounds using the median absolute deviation (MAD): the median plus or minus a chosen number of MADs. Raising that number widens the bounds and keeps more cells. The guidelines suggest more permissive filtering when studying rare cell populations, when the dataset has high technical quality, or when cell types naturally have extreme values, and their example is neurons with high mitochondrial percentage. They also reason that filtering more later is easier than recovering lost cells. He raises the mitochondrial setting above its default of 3 MADs.